**`tools` is compared, `tool_choice` is not**

`tools` belongs to the content that a thinking block's `signature` records on preserved-thinking models such as Claude Mythos 5.1, together with `system` and the earlier messages. `tool_choice` is left out of that comparison by the Claude API. In a replay of captured requests, switching `tool_choice` to `none` therefore prevents tool calls and leaves the check undisturbed. Removing a tool definition from the capture has the opposite effect: every request becomes a `tool_set_changed` break.